**We manage organization-level Claude resources and Managed Agents in an existing workspace from the same Terraform repo. How should the providers be laid out?**

Use two `anthropic` provider blocks, so that each carries only the access it needs. The default block has no alias and serves every resource lacking a `provider` line. Its Managed Agents resources go into whichever workspace its credential acts in, and that workspace has to exist before you plan. The second block has an alias and an organization-level profile, and each organization resource or data source names it explicitly:

```hcl
resource "anthropic_workspace" "research" {
  provider = anthropic.admin
  name     = "research"
}
```

Managing Managed Agents resources in a workspace that Terraform itself creates is a different case, and it requires two separate configurations.